**Q: Am I right that if a prompt hook denies a Bash command in Claude Code, I get a readable reason with it?**

That matches what Anthropic's plugin-dev hook migration guide describes. A prompt hook has an LLM evaluate criteria written in natural language, and the guide's Bash validation example ends its prompt with "Return 'approve' or 'deny' with explanation." One listed benefit is a natural language explanation in the denial.

The guide credits that Bash prompt hook with five other benefits as well. It catches all variations and patterns, it understands intent and not just literal strings, and it needs no script file. It is also easy to extend with new criteria, and it makes context-aware decisions. The comparison is with a command hook that only matched the string "rm -rf".